**Most thorough reconciliation report in TRES?**

Ledger Reconciliation (`RECONCILIATION_LEDGER`). The tres-report-advisor skill in the TRES Finance plugin for Claude Code calls it the most comprehensive reconciliation report TRES Finance offers, with 57 columns, 7 tabs and 5 check layers, and it compares on-chain data against the books. That depth isn't always needed. When all you want is a simple roll-forward check, the skill notes that Asset Roll Forward (`ASSET_ROLL_FORWARD`) is lighter and faster, so it is the better fit for that narrower job.